`CLAUDE_CODE_RETRY_WATCHDOG` is a Claude Code environment variable that changes what happens when a streaming request gets no response headers from the API. Without it, Claude Code aborts the unanswered request, retries it if the retry budget allows, and ends the turn with `API Error: No response from API` once the retry also passes its deadline. With the variable set, Claude Code continues retrying under its retry budget and does not end the turn at that point.